Viktor maintains cleanup scripts and added several switches for file-deletion prompts to `~/.claude/settings.json`. Claude Code behaves as it did before, and he suspects he chose the wrong file.

No settings file works for these. Claude Code reads the following variables from the launch environment only, the environment it is started from, and ignores them in the `env` block of user, project, local, and managed settings:

* `CLAUDE_CODE_DISABLE_POWERSHELL_CMD_RM_DENY`, which requires v2.1.283 or later
* `CLAUDE_CODE_DISABLE_DANGEROUS_RM_TIMEOUT`
* `CLAUDE_CODE_DISABLE_SUBSTITUTION_RM_PROMPT`
* `CLAUDE_CODE_DISABLE_INLINE_SHELL_RM_PROMPT`
* `CLAUDE_CODE_STRICT_INLINE_SHELL_RM_PROMPT`
* `CLAUDE_CODE_DISABLE_MOUNTED_DRIVE_RM_PROMPT`
* `CLAUDE_CODE_DISABLE_ULTRAREVIEW_TRUST_CHECK`
* `CLAUDE_CODE_DISABLE_UNCHECKED_ACTIONS_ERROR`

Viktor takes the entries out of his user settings. To use one, he sets it in his shell before launching `claude`, so that it is already present when the session starts.